Last spring's plant sale email worked well for a garden center, and Dmitri, who handles its marketing, wants to reuse it this year with fresh wording and a better-chosen group of recipients.

In the ActiveCampaign plugin for Claude, `campaign-strategist` handles this kind of request. It plans, generates, edits and troubleshoots email campaigns. The uses given in the plugin's listing include creating or drafting a campaign, rewriting an existing one, copying a past send, planning email content and choosing audiences.

Dmitri's task combines three of those uses. Copying a past send gives him last year's email as a starting point, rewriting updates the text, and choosing audiences settles who receives it. Drafting a campaign from nothing is covered by `campaign-strategist` too.